**Audio, video, share and chat helpers**

Four helpers in the Zoom Video SDK for Linux control the local user's own basic actions, and each is fetched from the SDK object. `getAudioHelper()` leads to `startAudio()`, which starts your audio. `getVideoHelper()` leads to `startVideo()`, which starts your video. `getShareHelper()` leads to `startShare()`, which shares your screen. `getChatHelper()` leads to `sendChatToAll()`, which sends a chat message.

```cpp
sdk->getAudioHelper()->startAudio();
sdk->getVideoHelper()->startVideo();
sdk->getShareHelper()->startShare();
sdk->getChatHelper()->sendChatToAll("Hello!");
```